**Spotting a truncated block while streaming in Ruby**

A streamed Claude content block that gets cut off shows up as a block whose name follows the pattern `incomplete_*`. The place to look for it in the Anthropic Ruby SDK is `ContentBlockStopEvent#content_block`. Release 2.25.0 (2026-12-22) introduced this handling along with handling for replayed output, and projects that use the RBI or RBS types will find those blocks covered there.